Security posture detection rules in a SIEM (security information and event management) system should fire on an activity that you stored from the Compliance API Activity Feed, never on the absence of one. A missing activity is ambiguous: it may be late, or it may correspond to a change that the feed does not record. Anthropic's sample rules all match stored `org_security_control_attestation_updated` activities.